After editing `docker-compose.yml`, placing the signing key, and adding the `agent_identity` settings for the first time, a plain restart is the wrong way to finish on a Compose-based self-hosted Claude Managed Agents server. The finishing command is `docker compose up -d`, issued from the Compose file's directory. Two situations use the procedure for applying a settings file change instead: a server on Kubernetes, and a change limited to the settings or key files.